`mcp_tool` and `unknown_tool` are placeholder tool names on the spans that Claude for M365 add-ins (Excel, PowerPoint, Word, Outlook) send to a custom OpenTelemetry collector. `mcp_tool` is the literal value recorded for any MCP (Model Context Protocol) connector tool, replacing the connector-specific name. `unknown_tool` is recorded for any other name that is not one of the add-in's own tools. This normalization applies even in setups where all span attributes are included.